**Q: My understanding is that Bluenote's agents automate regulatory paperwork but still keep human experts involved. Have I got that right?**

Yes. Bluenote deploys Claude-powered AI agents to automate the documentation involved in bringing a new treatment to market. Anthropic's case study gives regulatory submissions, clinical trial reports and quality validations as examples of such work, which can take days or weeks of a researcher's time. The agents process regulatory documents, generate technical reports with citations and handle multi-step workflows. They do this with guardrails and data traceability, and they highlight calls to action where human experts should contribute additional context and review the work.